Sam's script should print which Claude model each of his fintech team's agents runs on. It compares each agent's `model` value with the text `claude-opus-5-5`, never finds a match, and prints a nested structure where he expected a name.

The data comes from List Agents (`GET /v1/agents`) in the Claude API's Managed Agents beta. In Anthropic's example response for that endpoint, an agent's `model` is an object and not a string:

```json
"model": {
  "id": "claude-opus-5-5",
  "effort": {
    "type": "low"
  },
  "inference_geo": "inference_geo",
  "speed": "standard"
}
```

The model identifier sits in the `id` field, so Sam compares against `model.id`. The `effort` field is itself an object, with its value under `type`. The same object also carries `inference_geo` and `speed`, the latter set to `"standard"` in this example.